**One MCP server entry for Windows, macOS, and Linux devices**

A mixed fleet running Claude Desktop 3P often needs different values of **Command**, **Arguments**, **Headers helper script**, and **Environment helper script** for each platform. In the Enterprise Admin Console, an MCP server entry's own fields take the Windows values. The other platforms get their complete values, not partial ones, in identically named fields within the same entry. Administrators reach those fields by clicking **macOS** or **Linux** under **Per operating system**.